A research nurse at a cardiology unit has been asked to draft a study plan for a new heart drug and wants to see how real trials wrote theirs. She wonders whether the assistant will simply pull in whatever turns up online. Anthropic's clinical-trial-protocol skill, part of the healthcare plugin in the anthropics/healthcare GitHub repository, does not allow that. When its research step looks for published protocols, Claude may use only the ClinicalTrials.gov MCP Server, a required tool for the step, and generic web searches are ruled out. Claude takes the NCT IDs of relevant trials, identifiers such as "NCT04267848", and calls `get_trial_details` with each one to retrieve protocol documents. Protocol PDFs are extracted when they are available through the MCP interface. Claude also tells the nurse when it is searching for published protocols.